**Q: I thought the partner connectors for Claude for Financial Advisors only show up inside the plugin and aren't in the general connector directory. Is that right?**

No, they appear in both places. Anthropic's changelog on claude.com announced that eleven partner connectors are listed in the Claude connector directory and that the same eleven are included in the Claude for Financial Advisors plugin. The entry is titled "11 partner connectors for Claude for Financial Advisors." Someone browsing the directory can find these connectors listed there, and an advisor who uses the plugin has them as part of it. According to the changelog, the set spans areas such as research, fund data, alternatives, planning, and meeting context.